A developer who wants a quick look at which limits currently apply to their organization's Claude API usage can open `platform.claude.com/spending/rate-limits`, the Rate limits page of the Claude Console. A script that has to fetch those limits, or to set limits on a workspace, needs an interface that works from code. That interface is the Rate Limits API.